**Q: I listed the tools on the commerce-agents merchant MCP server and there's nothing for presenting results or loading skills. Did I break something?**

No, those omissions are deliberate. In anthropics/commerce-agents, the merchant agent on Managed Agents declares its presentation tools as custom tools in the manifest (`merchant-agent/agent.yaml`), and your portal executes them. The merchant-mcp-server therefore serves none of them, and `stage_shows_preview` is off. You also won't find `load_skill`, because the Managed Agents platform loads skills itself. There is no `run_analysis` tool on this server either. What you should see are the merchant tools: ten reads, five staged writes, and `discard_change`, `save_memory` and `apply_change`.